The 400 error reading `Schema is too complex for compilation.` reports that a Claude structured outputs request went past the internal limits on compiled schema size. It concerns the combined complexity of the request's schemas, which is more than can be compiled efficiently. Meeting the explicit limit of 256 tools with `strict: true` does not rule it out. Some rules and limits differ on Claude 5.5 and earlier models.